# Configuration review: a proposed Claude for Government change request

An administrator submitted four claims about the Config page and plugin uploads in Claude for Government. The reviewer's comments follow each one.

> "Our Telemetry endpoint was accepted months ago, so editing it is safe."

An old address proves nothing about the current check. Release 2026.09.11.1 made a breaking change that checks the **Telemetry endpoint** host name more strictly on save. The saved address stayed only because nobody has changed the setting since.

> "Telemetry headers can't be enforced, because the values are hidden after saving."

That is out of date. Release 2026.09.16.1 added the option to enforce settings with hidden values, Telemetry headers among them, from the Admin Console.

> "Chat always asks before a shell command, so both approval settings can stay off."

Please correct this. Release 2026.09.22.1 updated the help text for **Require approval for each command** and **Require approval for each fetch** to state that, when they are off, Chat and Cowork run shell commands and fetch pages without asking. For shell commands in Chat, that behavior was new since Claude Desktop 2.110.0.

> "The plugin only adds a status line, so the Runs code confirmation is a bug. Also, members can't make skills unless we allow it."

The prompt is expected. From release 2026.09.11.1, an upload asked for the Runs code confirmation if the plugin's `settings.json` set anything other than its default agent or a `$schema` reference, and a status line counts. The skills claim is backwards: "Let members create skills", added under Config > Integrations in release 2026.09.15.1, is on by default. Turning it off is what stops members from creating or uploading their own skills in Claude Desktop.